A small environmental newsletter wants Claude to prepare topic summaries ahead of each weekly issue. Nobody is waiting at a screen for them, and the Ruby developer would like to hand over the whole list at once and gather the answers later.

Message Batches on the Claude API fit this, since a batch bundles message requests and can take up to 24 hours. In the Ruby SDK, `client.messages.batches.create` takes a `requests:` array. Every request has a `custom_id`, which labels it, and a `params` hash holding the message parameters such as `model`, `max_tokens` and `messages`:

```ruby
batch = client.messages.batches.create(
  requests: [{
    custom_id: "request-1",
    params: {
      model: :"claude-opus-5-6",
      max_tokens: 16000,
      messages: [{ role: "user", content: "Summarize climate change impacts" }]
    }
  }]
)
```

Each further topic becomes another hash in `requests:`, with its own `custom_id`.